Anthropic's effort comparison example, which runs one prompt at each effort level and compares tokens and time, is marked stable on seven platforms: the Claude API, Amazon Bedrock, Amazon Bedrock (bedrock-runtime), Claude Platform on AWS, Claude Models on Google Cloud (Anthropic managed), Claude Models on Google Cloud (Google managed) and Microsoft Foundry. It is also marked ZDR eligible, with restrictions that apply to Covered Models.